**Limiting the content size of exported spans**

Long prompts, model responses, and tool inputs and outputs can be cut to a chosen number of bytes per span before the Claude API delivers them to a telemetry destination, the OpenTelemetry endpoint that an organization registers. Without a chosen bound the setting reads `null`, leaving just the API's own maximum. The bound matters only with `content_mode` set to `content`, the mode in which spans carry message and tool content. A `metadata_only` destination stores the number until then. This setting is `traces.max_content_bytes`.